A streaming refusal needs handling in any app that streams from the Claude API. A refusal is a response that a safety classifier declined, and during streaming it can arrive after text has been displayed to the user. Because partial output from a refusal should be discarded, the app has to deal with text that is already on screen, not only with empty responses.